**Q: We list `private_key_jwt` now, so I'm planning to restrict the setup scope to Claude's confidential client today. Claude switches over by itself, right?**

Don't restrict it yet, because the switch has to be requested. To ask that Claude use the `/confidential_client` form of its client ID, `https://claude.ai/oauth/mcp-oauth-client-metadata`, for express admin setup, email `mcp-review@anthropic.com` and include your issuer URL. Until Anthropic confirms the change, keep granting `ema_issuer:manage` to the client Claude uses today.

Express admin setup is the flow in Enterprise Managed Auth, on Claude Team and Enterprise plans, where an administrator registers a trusted issuer for your connector from Claude. The `ema_issuer:manage` scope is what authorizes it.